**The diff dialog in Claude Code**

The diff dialog is what the `/diff` command opens when Claude Code runs with the classic renderer. It appears as a bordered block above the prompt and lists your changed files, each with its count of added and removed lines. The files are compared against `HEAD`, unless you have chosen another comparison in the diff panel, the side panel that `/diff` opens under fullscreen rendering. In that case the dialog uses the choice you last made there for the same repository. Disabling the built-in `cc-plugin-diff` mod in `/plugin` brings back Claude Code's earlier diff viewer instead.